**Does the project's own suite cover the patch?**

Whether patched code is exercised by the project's own tests is something the Claude Security plugin for Claude Code records for each patch it writes. Only the project's suite matters for this answer: if the sole check that ran the code was an ad-hoc harness put together by the verifying agent, the code is still considered uncovered. The answer goes in a required true/false field of each `patch_written` unit in `patches.json`, and an uncovered patch is marked `"untested": true`.